Routing in Claude for Government places people in an organization when they sign in, so nobody can be routed until the tenant has at least one. Anthropic may have created an organization already, in which case the tenant administrator sees it listed and can simply continue. An administrator who wants to add one completes the **Add organization** form. Both the list and the form are on the **Organizations** step of the tenant setup wizard.